How many commands does a setup script need before code can convert Model Context Protocol (MCP) types to Claude API types with Anthropic's client-side MCP helpers? For C#, the answer is two, one for the helpers and one for the MCP client:

```bash
dotnet add package Anthropic.Mcp
dotnet add package ModelContextProtocol
```

Three other languages manage with one. Go uses `go get github.com/anthropics/anthropic-sdk-go/v2/mcp`. TypeScript uses `npm install @anthropic-ai/sdk @modelcontextprotocol/sdk`. Python, at version 3.10 or later, uses `pip install "anthropic[mcp]"`.